The owner of a small wedding-speech drafting service on the Claude API approved money for speed testing but never said how much more each speech may cost. Reading the results, she finds that a paid option was skipped and wonders whether she ever ruled it out.

A measured latency search on the Claude API, which weighs many changes (levers) on an eval, answers this in the options table. A lever marked "not tried" for being above the cost limit has its price written in the entry, so she can see what it would take.

A second note applies in her case. A budget for measuring is not a cost limit per task, so the limit in force was the default and not one she named. The entry therefore also says that no extra cost was agreed. Had she named a limit, the price alone would be required.